**Q: Is there a special "chat with file" endpoint for documents I've uploaded to Claude? I assume it's still behind a beta flag too.**

Neither. You use the regular `client.messages.create` call with no beta header. The user message's `content` array holds a text block with your question and a `document` block carrying the Files API `file_id`. In TypeScript, where `uploaded` came from `client.files.upload` (SDK 0.119.0 or later):

```typescript
const response = await client.messages.create({
  model: "claude-opus-5-6",
  max_tokens: 16000,
  messages: [
    {
      role: "user",
      content: [
        { type: "text", text: "Summarize the key findings in this report." },
        { type: "document", source: { type: "file", file_id: uploaded.id } },
      ],
    },
  ],
});

for (const block of response.content) {
  if (block.type === "text") console.log(block.text);
}
```

The loop walks the reply's content blocks and prints the text ones. The file content is billed as input tokens.